**The `server-side-fallback` beta in multi-turn conversations**

The beta header value `server-side-fallback-2026-07-01` enables server-side fallback, with which the Claude API retries a refused request on another model. In a multi-turn conversation it belongs on every request, including turns after the one that fell back. The message history can hold a `fallback` block from an earlier response, and the API rejects such a block with a 400 `invalid_request_error` if the request has no `server-side-fallback` beta.